# Design note: approvals when nobody is watching Claude Desktop on 3P

Claude Desktop on third-party (3P) can start work while the user is away, through a scheduled task (a saved prompt run at set times) or through a reminder (a follow-up that Claude sets for later, in version 20.12914.0 or later). Whether that work completes depends on how its approval prompts get answered. Four mechanisms are involved.

**The task's mode.** In a deployment where `autoModeEnabled` is `true`, a user who creates or edits a scheduled task in the Claude tab finds **Auto** and **Manual** under **Permissions**. Choosing **Auto** requires a model that supports it, so check the task's model first.

**Reminders add no authority.** Claude doesn't ask before it sets a reminder. What it does afterward is governed by the permission mode of the task, and any prompt it raises waits for the user to answer.

**Lasting approvals can have a lifetime.** Each scheduled run is a new session, so an approval for one run ends with that run, and users choose an option that lasts instead. Administrators use `mcpScheduledTaskApprovalLifetimeDays` to set for how many days a task's approvals hold. The key applies to approvals of connector tools and of file deletion, and certain approvals aren't subject to it.

**Stalled runs are visible.** The state of the latest run appears on each task's page and on the **Scheduled** pages of the Claude and Code tabs. A user may see **Needs input** or **Waiting for you to sign in** there, and other statuses include **Last run failed, will try again** and **Didn't run**.